An agency account lead, Renée, sends a client the link to a prototype of their new loyalty-program screens. The client works at another company and writes back that the link won't open.

Renée's agency is on a Team plan, and that is the first thing to consider. On Team and Enterprise plans, an owner of the organization decides whether a Claude Design design can be shared outside the organization. The decision is the owner's, so Renée can ask an owner what is allowed. Invited people also need a Claude account.

To get the work to the client today, she uses Export and sends a file instead of a link. Share > Export produces the whole prototype as one HTML web page, and she can also export every artboard in one PDF.